To find where a user's practice setting is stored after setup, look under `## Company profile` for the line labeled `**Practice setting:**`. The answer, whether midsize firm, government or another option, is also reflected in how the `## Governance team and escalation` section is structured. Both locations are in the practice profile, the plugin's configuration file, and both are written by the `cold-start-interview` skill of ai-governance-legal, a plugin in Anthropic's claude-for-legal GitHub repository.